An administrator named Gordon set one connector tool to `ask` for his organization. A developer then reports that Claude Code won't approve that tool by itself inside her container, although she chose the mode that skips permission prompts. She also sees a prompt for a tool covered by her own rule to always ask.

Both results are intended. No Claude Code permission mode, including `bypassPermissions`, auto-approves connector tools that the organization set to `ask`, in sessions where that setting reaches Claude Code. Tools matched by an explicit ask rule are treated the same way, apart from cases such as a bare `Bash` ask rule where sandbox auto-allow replaces the prompt.

Switching modes won't change this. If she needs approval without a person present, a `PermissionRequest` hook or a mod can approve some, though not all, of the actions that no mode auto-approves.